Moving a museum-grade map-cataloguing assistant from the Claude API to Claude Platform on AWS raises one checklist question: which models drop off? Cataloguers work through whole collections in a single conversation, so the assistant has older entries summarized and passes recent reasoning forward.

That relies on compaction and preserved thinking, which is in beta on the Messages API and needs the `compact-2026-09-04` header. The API writes the summary, so thinking blocks in kept turns can stay valid. Claude Platform on AWS supports seven models for it: Claude Fable 5.2, Claude Fable 5.1, Claude Opus 5.6, Claude Opus 5.5, Claude Sonnet 5.6, Claude Sonnet 5.5 and Claude Haiku 5.5. Compared with the Claude API's nine, only Claude Mythos 5.2 and Claude Mythos 5.1 are missing, so any route that uses a Mythos model needs a replacement.